An auditor with per-item results from an eval of a Claude API application needs somewhere to begin looking for bugs. One productive filter is to pull out each item on which the plainly stronger variant lost to the plainly weaker one. On such items a faulty case or a faulty grader is a far more frequent explanation than a true reversal in ability, so they merit close inspection. Claude Platform's eval health checklist calls them inverted items and uses them as a smoke test.